**Q: What do I actually get back from `/regulatory-legal:policy-redraft`?**

A: The output of this skill in Anthropic's claude-for-legal repository is a Policy Redraft Memo. It opens with a work-product header and a reviewer note, then identifies the gap, the regulation and the policy, with the status "PROPOSAL — not yet reviewed or approved". A Bottom line follows in three sentences: what the gap is, what the redraft does, and what needs review. After that come the marked-up policy sections, limited to those affected, and a change summary table with the columns #, Provision, Current, Proposed, Why and Verify. The memo ends with a before-applying checklist and a list of next-step options.